**Every day, risk detection skips more of our sessions on self-hosted Managed Agents. Can I find out which ones, and should the trend worry me?**

The console won't tell you which ones, because the page gives only a count, such as **Last checked 6 of 9 sessions**. The server log does name them. Search it for these four strings:

- `call failed`
- `no usable reply`
- `session not reviewed`
- `session left out`

Some gaps have ordinary causes: a session is left out when it's too large or when the check reached a limit. A gap that keeps growing, like yours, deserves attention, since it can mean that the server has lost access to the model.